**Writing the pod spec now: what gets mounted where for spiffe-helper and my Claude API client?**

Two things get mounted when spiffe-helper runs as a Kubernetes sidecar for Anthropic's Workload Identity Federation.

- **The shared token volume.** Define an `emptyDir` with `medium: Memory`, and mount it at `/var/run/secrets/anthropic.com` in both the sidecar and the application container.
- **The SPIRE Agent socket.** Mount it from the host into the sidecar, which uses it to fetch tokens.

The `medium: Memory` setting is there because the JWT-SVID, the signed identity token that SPIRE issues, is a bearer credential. A memory-backed volume means the token never reaches the node's disk. Finish by setting `ANTHROPIC_IDENTITY_TOKEN_FILE=/var/run/secrets/anthropic.com/token` on the application container.